**Installing Claude on many Windows PCs without user interaction**

An IT team that wants Claude on every Windows device, with installs and updates controlled from one place, can automate the job if the organization is on a Team or Enterprise plan. Four routes are available: Microsoft Intune, SCCM, Group Policy, and PowerShell. Each of them delivers the Claude Desktop MSIX package, which is also the file to feed straight into an enterprise management tool for a silent deployment.